# Questions and answers: models and GA milestones in the Anthropic TypeScript SDK

**Which release added `claude-opus-5`?**
Version 0.115.0 of the Anthropic TypeScript SDK added it on 2026-07-24.

**What about the Opus models before it?**
Support for `claude-opus-4-7` came in 0.90.0 (2026-04-16), and `claude-opus-4-8` followed in 0.100.0 (2026-05-28).

**Did any release add two models together?**
Yes. On 2026-06-09, version 0.103.0 added both `claude-mythos-5` and `claude-fable-5`. Three weeks later, on 2026-06-30, version 0.108.0 added `claude-sonnet-5`.

**Was anything deprecated in this period?**
Version 0.89.0 (2026-04-14) marked Sonnet and Opus 4 as deprecated.

**When did the Files and Skills APIs become generally available (GA)?**
That happened in 0.119.0 (2026-08-19), which also introduced the computer use and browser use toolsets. From 0.122.0 (2026-08-27), the beta namespaces `client.beta.files` and `client.beta.skills` returned the same shapes as `client.files` and `client.skills`.

**Which version accepts Standard Schema?**
The SDK's helpers gained Standard Schema support for structured outputs and for tools in 0.121.0 (2026-08-26).

**Was the `updates` thinking display mode GA at launch?**
No. Version 0.121.0 added it as a beta.

**When did Organization API endpoints appear?**
Support was added in 0.121.0, and version 0.130.0 (2026-09-30) later reported the endpoints as GA.

**Which version covers `claude-opus-5`, the browser use toolset and Standard Schema together?**
The three minimums are 0.115.0, 0.119.0 and 0.121.0, so the combination needs 0.121.0 or later.